**`tunnel_token_revoked` (Claude Compliance API activity)**

`tunnel_token_revoked` is the activity type that `GET /v1/compliance/activities` returns when an access token for MCP tunnels was revoked. The `TunnelTokenRevoked` object identifies the revoked token by its `token_id` string. It can also carry `token_name`, an optional, nullable field holding the name that the administrator gave the token when it was created, if any.